Once a month, someone at a veterinary telehealth company compares the security log with what the team remembers signing off, and a few entries are always absent. The connector saves its last cursor and asks only for what comes after it.

The gap comes from how Security posture activities reach the Activity Feed of the Compliance API on Claude Platform. These activities record changes to attestations, which are people's recorded statements about security controls. Any of them can become queryable later than the feed's usual 1-minute indexing lag, carrying a `created_at` that is already in the past. A connector that only moves forward, from a cursor or an advancing `created_at.gte`, has already passed that point and never sees the activity.

The fix is a fixed look-back window: re-read the last 4 hours on every run, re-read 15 days once a day, and skip any `id` already stored.